**Q: I'm new to the Compliance API. How can I tell when someone changed what Claude Desktop is allowed to run on members' computers?**

Look at `claude_desktop_deployment_configuration_updated` activities, recorded when an administrator creates or replaces the Claude Desktop deployment configuration:

```
GET /v1/compliance/activities?activity_types[]=claude_desktop_deployment_configuration_updated
```

Each one can carry an optional `local_execution_settings_changed` array of strings. It lists, by setting path, the local-execution settings whose value the update added, changed or removed, both organization-wide and per group. Example paths are `inference.credential.command`, `mcp.localStdioEnabled` and `mcp.managedServers["<server name>"].toolPolicy`. You learn that a setting such as the credential command changed, but not what it changed to, because the values themselves are never included.